**Decision guide: deferred server tool or paused code in a Claude `tool_use` response?**

A Claude Messages API response can show a server-side block without a result next to a client `tool_use` block, which is a call your application must run. That shape has two meanings.

**Claude called both tools directly.** The server call is waiting to start. It appears as a `server_tool_use` or `mcp_tool_use` block, and no flag labels it as pending. You can tell only because no result block, such as `web_search_tool_result`, repeats its `id` in `tool_use_id`. Sending your results causes the API to run it.

**Programmatic tool calling is in use.** Here the client call was issued by code executing inside the `code_execution` tool. The block's `caller` field names the `code_execution` block responsible. That code is already under way and has paused for your `tool_result` blocks, so sending them resumes it. Its own result block appears when the code finishes, possibly after several rounds of tool results.

**What to send.** The user message is identical in both situations: `tool_result` blocks only. The surrounding request varies:

- With programmatic tool calling, pass back the `id` from the response's `container` field.
- With any response that includes a `container`, return its ID.
- With a waiting `mcp_tool_use` block, repeat the earlier `mcp_servers`.

**How trailing content fails.** Adding text after the results yields a 400 `invalid_request_error` either way. With programmatic tool calling the message includes `only tool_result blocks are allowed`. For a waiting web search it includes ``was found without a corresponding `web_search_tool_result` block``, since the extra content ends the turn before the search runs.